# How to handle Claude Code credential errors in the right order

Several Claude Code credential messages have a two-step fix in which the sequence matters.

## Confirm that it is an authentication problem

All of these are authentication errors, including the two that start with `API Error`:

- `OAuth token revoked`
- `Failed to authenticate: OAuth token revoked`
- `API Error: 401 OAuth` followed by `token has expired`
- `API Error: 401 Invalid authentication credentials`
- `Failed to authenticate: OAuth session expired and could not be refreshed`

## Check status before logging in

1. Run `/status` when you see `no usable credential — see detail`, `Not logged in · Run /status for details` or `Run /status for details · API Error`.
2. Consider `/login` only after that. If you hold an Enterprise Admin Console sign-in and log in to another account with `/login`, the new login replaces it.

## Replace a used refresh token

`CLAUDE_CODE_OAUTH_REFRESH_TOKEN` is an environment variable that holds a refresh token. When Claude Code prints `The refresh token in CLAUDE_CODE_OAUTH_REFRESH_TOKEN was used for this attempt`:

1. Scroll up to the refusal printed above that line and fix what it reports.
2. Set `CLAUDE_CODE_OAUTH_REFRESH_TOKEN` to a new token.

## Finish an incomplete logout

After `Couldn't finish logging out.`:

1. Delete or empty the credentials file, following the instruction in the message.
2. If the message includes a link, use it to revoke your login. This step applies only when a link is given.